# Comparing two replacements: service accounts and agents in the Anthropic Terraform provider

A federation rule can target a service account, and a deployment names an agent. In both cases another object depends on the resource you want to replace, and the Anthropic Terraform provider calls for a different procedure for each.

Both procedures involve deletion protection. Before a protected resource can be destroyed or replaced, `deletion_protection = false` has to be applied in an apply of its own. A resource that was replaced gets `deletion_protection = true` back in a further apply.

**Service account.** A new name replaces the account. When a federation rule targets it, add `lifecycle { create_before_destroy = true }`, which makes Terraform create the new account and update the rule before archiving the old account. Three applies follow: one that turns protection off, one that changes the name, and one that sets `deletion_protection = true` again.

**Agent.** Destroying or replacing an agent permanently archives every deployment it has, and the plan shows no trace of this. Repointing the deployments in that same apply fails to save them, because the old agent is destroyed first by default. The procedure therefore uses a second resource block and two applies. The first apply adds the new agent's block, points each deployment's `agent` argument at it (changing `version` where the argument sets one), and turns off deletion protection on the old agent. After that apply succeeds, remove the old agent's block and apply again.

| | Service account | Agent |
|---|---|---|
| Dependent object | Federation rule | Deployments |
| Technique | `create_before_destroy` | A new resource block |
| Applies | Three | Two |